Claude's PubMed connector accesses only research articles that are publicly available. Personal health information and patient data cannot be reached through the integration. The search queries you submit are used for one purpose, which is retrieving relevant articles, and the data that comes back is drawn from official NCBI sources.